**How to attribute a multi-customer coding agent built on the Claude Agent SDK or Claude Code**

Suppose a product runs coding agents on behalf of several companies, and each company's traffic should be distinguishable to Anthropic. The mechanism is a user profile: one record per end customer, identified by a `uprof_` ID.

**Step 1: Provision a credential for managing profiles.** Use an access token with the `workspace:developer` scope. If a service account owns it, give that account the developer or admin role, at either the organization or the workspace level. If a person owns it, that person must be a developer, admin, owner, or primary owner in the organization.

**Step 2: Create one profile per company** with `POST /v1/user_profiles`, and save the returned ID on the customer record.

**Step 3: Send the ID as a custom header.** Configure the Claude Agent SDK or Claude Code to add `anthropic-user-profile-id` with the company's ID as its value.

**Step 4: Launch one process per company.** A custom header covers everything a process sends, so two customers can't share one.

**Step 5: Authenticate from the right organization.** The agent needs a credential from the organization that created the profile; a claude.ai login is not suitable. Outside Microsoft Foundry, a request from one organization that names a profile from another can be refused with a `400` `invalid_request_error`. That holds even when you own both, for example one on the Claude API and one on Claude Platform on AWS. Your Anthropic account team can arrange for one to share its profiles with the other.

**Exception: Amazon Bedrock.** If the agent runs against Bedrock, contact your account team instead of using the custom header.